Spent credits and a published 7-day share link are what follow when a user prepares a Due Diligence Statement with the Claude marketplace plugin for the EU Deforestation Regulation. This step is therefore not a read-only action. The plugin, called EUDR compliance, flags it in its own listing as an example of tools that go beyond reading. The document in question is the signed Annex II statement.